**Admin controls plugins and hasn't made Design available. Am I blocked from building a design spec in Cowork?**

You aren't blocked. The Design plugin is optional for assembling a design spec in Claude Cowork. If your admin manages plugins and this one isn't available yet, skip the plugin step and use a plain prompt against your working folder, the folder on your machine holding the threads, notes and screenshots:

```
Assemble everything in this folder into a single design spec. Structure it as problem, goals, constraints, proposed solution, open questions, and out of scope. Quote the source for any decision already made and flag anything contradictory.
```

That prompt works without the plugin. What the plugin adds is ready-made skills such as /design-handoff, already shaped to the section order most design reviews expect.